Why can't a workspace where Anthropic keeps no prompts or responses also be protected by your own key? The two features work on different assumptions. One encrypts data that has been stored, and the other means prompts and responses are never stored. On Claude Platform the first is called customer-managed encryption keys (CMEK) and the second is legacy zero data retention (Legacy ZDR), and they can't be applied to the same workspace.